**New to Claude Code. What actually is a subagent, file-wise? Where does it go and what's in it?**

A subagent in Claude Code is a markdown file placed in `.claude/agents/`. It defines an isolated assistant meant for a specific side task. The file has two parts. At the top is YAML frontmatter, which holds a name and a description, with optional fields for the model and for tool access. Below the frontmatter comes the body, and whatever you write there becomes that subagent's system prompt. The frontmatter identifies and configures the subagent, and the body holds the instructions it works from.